**`toolsets` and GitHub security alerts**

`toolsets` determines whether Claude Desktop's built-in GitHub connector can act on security alerts. For third-party (3P) deployments, v19.28495.1 (2026-12-15) let Claude dismiss, resolve, reopen, or assign security alerts where `toolsets` includes any of four values: `all`, `code_security`, `dependabot`, or `secret_protection`. By default, Claude asks first before it takes one of these actions.